# Questions and answers: why did Claude in Chrome stop to ask me?

Claude in Chrome, available on paid plans, pauses for different reasons depending on the permission mode and on whether the side panel is the classic one or the Cowork one, which runs as a Claude Cowork session.

**I approved a plan in the classic side panel. Why another request?**
In "Manually approve" mode, an approved plan lets Claude act independently only within its parameters. Claude sticks to the websites the plan lists, so a new site needs your manual approval, and it won't deviate from the plan without permission. Sensitive actions, such as a file download or entering sensitive information into a page, also bring a check.

**Why does the Cowork side panel ask so often in "Manually approve"?**
That combination has no up-front plan. After possibly asking one or two clarifying questions, Claude starts and seeks approval before each action. You respond with Allow all for this website, Allow this time only, or Deny.

**I chose "Automatically approve." Why a question now?**
This mode blocks actions that Claude determines to be unsafe. After a block, Claude either finds a safer route to complete the task or stops and asks you directly.

**Why is "Automatically approve" suddenly asking at every step?**
Claude returns to step-by-step permission requests when it keeps running into blocks.

**Shouldn't "Skip all approvals" never ask?**
It has one exception. If you set a connector tool to "Always ask," Claude is built to ask each time before using it, even in this mode. A scheduled task may finish without that tool.